One way to develop a Retrieval Augmented Generation (RAG) system with Claude is to start with a basic pipeline, build an evaluation system right after it, add summary indexing, and finally combine summary indexing with re-ranking. Anthropic's Claude Cookbook guide on RAG from July 2, 2024 follows this order. It labels the three pipeline stages Level 1 (Basic RAG), Level 2 (Summary Indexing) and Level 3 (Summary Indexing and Re-Ranking).